"Sessions with no folder" was added as a Code setting in Claude Desktop v18.35363.2 (2026-12-04). It let your phone or claude.ai start a Remote Control session on your computer without choosing a folder. The setting was off by default, so it had to be turned on first. It wasn't available in third-party deployments or where a HIPAA restriction applies.